An egress rule that allows `198.41.192.0/19` and `2606:4700:a0::/44` on TCP 7844 alone is incomplete for tunneling to private Model Context Protocol (MCP) servers from Claude Platform, since UDP 7844 is listed as well. Those two ranges are the tunnel edge. The component connecting to them at runtime, always in the outbound direction, is cloudflared, part of the stack for MCP tunnels (research preview).